The m5-onboard skill in the cwc-makers plugin requires Claude to stop and relay the download-mode button steps (hold G0, briefly press RST, release G0 about a second later) when the log of `onboard.py` shows `Enter download mode` or the script appears to wait at the FLASH stage. Until the user confirms that the Cardputer's screen is dark, Claude is told not to move on, retry the script or attempt a software workaround. A later `Manual reset` prompt is handled the same way: Claude relays the physical step and waits for the user.